Visitors at a science museum ask a voice kiosk short questions, and the developer wants replies to start quickly. For months, one sentence in the instructions did the job: "answer directly without deliberating." After the switch from Claude Fable 5.1 to Claude Fable 5.2, the model reasons before it answers anyway.

The control to use on Claude Fable 5.2 is the effort parameter, which sets how deeply the model thinks. Claude Fable 5.1 usually follows a prompt line that asks for less thinking. In Anthropic's testing, that kind of line didn't stop Claude Fable 5.2 from thinking at `medium` effort and above, and the default level is `high`.

The developer should delete the sentence from the kiosk's prompt and lower the effort level. Turning thinking off isn't an option: adaptive thinking is always on for Claude Fable 5.2, and `thinking: {type: "disabled"}` returns a 400 error.